**I'm connecting mcpdo straight to a URL rather than a saved catalog entry. How do I choose between the legacy and modern MCP protocol?**

Pass `--era` to `connect`. The experimental `mcpdo` client negotiates the same protocol eras as the other MCP Inspector clients, and the flag accepts `legacy`, `auto` or `modern`:

```bash
mcpdo connect https://example.com/mcp --era modern
```

For an ad-hoc target such as that URL, `--era` is the only way to set the era. A catalog entry can carry its own `protocolEra` setting, and in that case `--era` overrides it. The choice matters for some commands: `events/*` commands fail with `events_unsupported` on a legacy connection, for example.